The integer `cache_missed_input_tokens` estimates how many input tokens came after the point where a Claude API request diverged from the previous one, which indicates how much cacheable prefix was lost. Cache diagnostics includes it with `model_changed`, `system_changed`, `tools_changed` and `messages_changed`.

```json
{
  "diagnostics": {
    "cache_miss_reason": {
      "type": "system_changed",
      "cache_missed_input_tokens": 41850
    }
  }
}
```

The figure comes from byte lengths before tokenization. It shows magnitude, is not a billing number, and can differ from `usage.input_tokens`, occasionally exceeding it.